**Create Action URL (Claude API, User Profiles)**

Create Action URL is an endpoint of the Claude API's User Profiles. It creates a link that sends the profile's end customer to the Verification Portal. A user profile is the record that a platform registers for an end customer it serves, and the profile's ID goes in the path of the request, which uses the POST method:

```
POST /v1/user_profiles/{user_profile_id}/action_urls
```